An architect has a project in Claude Desktop on third-party (3P) with many old threads, and Claude produced cost tables and draft letters in several of them. Before freeing disk space, he planned to open each thread and save those files by hand.

Where project chats are on, the **Storage** window in Claude Desktop 20.10192.0 or later does that step itself. The window deletes inactive chats and tasks even in a project that is in use, but it first copies the files that Claude made in a project's thread to the project's folder. If it can't copy the files, it keeps the thread.

He confirms that his app is on 20.10192.0 or later and that project chats are on, then opens the window from **Settings > Desktop app** with **Manage** next to **Storage**. The deleted threads themselves can't be restored, and pinned sessions are left alone.